**When macOS blocks a non-Apple `ssh` from the local network**

macOS can deny local network access to an `ssh` program that didn't come from Apple. If that program is first on the `PATH` and nothing is pinned in `sshClientPath`, Claude Desktop 2.9939.2 or later connects the SSH remote session with another program. Authentication and `ssh_config` handling are then that program's, and a script in the first `PATH` position is skipped for this connection. The program the app turns to is `/usr/bin/ssh`.